**Q: I'm new to the Zoom Meeting SDK for Windows. I assumed the share controller is what I call to start and stop receiving screen share frames. Have I got that right?**

No, that job belongs to the renderer. In the screen share capture example from the partner-built Zoom plugin in Anthropic's knowledge-work-plugins repository, `createRenderer()` produces an `IZoomSDKRenderer`. That renderer receives share frames through `subscribe(userId, RAW_DATA_TYPE_SHARE)` and stops with `unSubscribe()`, spelled with a capital S. The example uses the share controller, `IMeetingShareController`, to find out which user is sharing. It creates the renderer by passing the address of an `IZoomSDKRenderer*` and the delegate object whose callbacks get the frames:

```cpp
err = createRenderer(&g_shareRenderer, g_shareDelegate);
```